**Q: My GC wants to know what we should actually do once the findings are in. How does the employment-legal memo template handle recommendations?**

It groups them by action type. The internal-investigation skill in Anthropic's employment-legal plugin gives the memo's Recommendations five headings. Disciplinary action, if there is any, must state the basis and not just the outcome. Policy or process changes apply if a gap in policies contributed. Training is included if indicated. Further investigation lists any threads that were not fully resolved. Monitoring covers any follow-up needed. Like every output of the plugin, these recommendations are a draft that a lawyer reviews, verifies and decides on.